# Worked example: the Claude Desktop remote server for an aarch64 musl host

An administrator is preinstalling the two programs that Claude Desktop runs on a Linux host in SSH remote sessions: the remote server, also called the SSH helper, and Claude Code. On the host, `uname -m` prints `aarch64` and `ldd --version` names musl.

Those outputs decide the builds. The remote server takes `linux-arm64`, because only the architecture matters for it: glibc and musl hosts share a build, and the alternative is `linux-amd64`. Claude Code depends on both outputs, so it takes `linux-arm64-musl` here. Its other builds are `linux-x64`, `linux-arm64` and `linux-x64-musl`.

In an empty folder on the Linux download machine, she fetches the remote server and unpacks it:

```bash
HELPER="<SSH helper version>"
HELPER_BUILD=linux-arm64
CODE_BUILD=linux-arm64-musl
curl -fsSL -o helper-manifest.json "https://downloads.claude.ai/claude-ssh-releases/$HELPER/manifest.json"
curl -fsSL -o claude-ssh.zst "https://downloads.claude.ai/claude-ssh-releases/$HELPER/$HELPER_BUILD/claude-ssh.zst"
zstd -d claude-ssh.zst -o server
```

Once the `claude` file and Claude Code's `manifest.json` are in the same folder, she verifies Anthropic's signature on that `manifest.json` and then compares all three files with the manifests:

```bash
jq -r --arg b "$HELPER_BUILD" '.platforms[$b] | "\(.checksum)  claude-ssh.zst\n\(.binarySha256)  server"' helper-manifest.json | sha256sum -c
jq -r --arg b "$CODE_BUILD" '.platforms[$b] | "\(.checksum)  claude"' manifest.json | sha256sum -c
sha256sum server claude
```

She sees `claude-ssh.zst: OK`, `server: OK` and `claude: OK`, and she saves the two checksums that follow for comparison on the host. The remote server's manifest carries no signature, so its two `OK` lines prove only that her copies match what `downloads.claude.ai` served.

On the host, the two programs are named differently. The remote server keeps the name `server` inside a folder named for its version, at `/usr/libexec/claude-desktop-ssh/srv/<SSH helper version>/server`. For Claude Code the version is the file name: `/usr/libexec/claude-desktop-ssh/ccd-cli/<Claude Code version>`.